One long shared text plus many different questions is the shape that prompt caching rewards in Claude's Message Batches API. In Python, give each request an identical system prompt, flag its large block for caching, and change nothing but the user turn. Hits are likelier this way, though still best-effort.

```python
import anthropic
from anthropic.types.message_create_params import MessageCreateParamsNonStreaming
from anthropic.types.messages.batch_create_params import Request

client = anthropic.Anthropic()

def build(custom_id, question):
    return Request(
        custom_id=custom_id,
        params=MessageCreateParamsNonStreaming(
            model="claude-opus-5-6",
            max_tokens=1024,
            system=[
                {
                    "type": "text",
                    "text": "<the full text of a novel>",
                    "cache_control": {"type": "ephemeral"},
                },
            ],
            messages=[{"role": "user", "content": question}],
        ),
    )

message_batch = client.messages.batches.create(
    requests=[
        build("plot", "Outline the plot."),
        build("setting", "Describe the setting."),
    ]
)
```

The flag that marks the block is `"cache_control": {"type": "ephemeral"}`.